# Decision Guide: What to Ask Claude for After the First AI Policy Draft

Once Claude has drafted an AI usage policy for your nonprofit, the next request depends on who has to use the policy. Continue in the same conversation and pick by need.

| Your need | What to ask Claude for |
|---|---|
| All staff must learn the policy | Training slides and handouts with policy highlights, practical examples, common scenarios and decision trees for escalating to human judgment |
| The board must be introduced to it | A PowerPoint deck on why AI governance matters, key provisions, the timeline and how compliance will be measured |
| Donors want to know your approach | Messaging for annual reports, website FAQs and direct questions |
| One team needs only its own rules | A condensed role-specific version |
| The policy misses a risk of yours | A stronger version of that section |

Role-specific versions make the policy more actionable. Program staff might get a single page on protecting beneficiary data, while the development team gets guidelines on donor communications and prospect research.

Strengthening a section is the choice when the content itself falls short. Treat the draft as a starting foundation and name the topic to expand, for instance volunteers' use of AI tools, images of minors, or AI-generated content in advocacy work.

For day-to-day tracking, look to the Excel implementation workbook that Claude produces alongside the policy in Claude Academy's example. It has tabs for use case requests, risk assessment, training, vendor evaluation, compliance monitoring and exception logs, plus dropdowns, conditional formatting, scoring formulas, frozen headers and an executive dashboard.